**Q: Our group works on proteins and small molecules, and I had Claude Science pegged as a tool whose analysis side is all sequencing. Am I wrong about that?**

You are, because protein and chemistry work is listed as well. In the "Analyze" stage of Anthropic's Claude Science product guide, the protein use cases are proteomics quantitation and interpretation, protein structure prediction, and homolog search. Cheminformatics has its own entry with three tasks: ADMET prediction (absorption, distribution, metabolism, excretion and toxicity), similarity search, and structural alert flagging. The guide lists these alongside sequencing-oriented work such as single-cell RNA-seq analysis and variant calling, all as examples of the end-to-end pipelines that Claude Science runs.